**Q: We treat a refusal as the end of all activity in a session. Is that assumption still good once async tools are on?**

It isn't. In a Claude Managed Agents session with async tools (beta, select models), a refusal causes a **stop**, as do the budget and many errors. A stop halts the agent, but it usually leaves the agent's scripts open. Scripts are the short programs through which the agent calls its tools, so a halted agent does not mean that those scripts have ended.

Read the "Use async tools safely" guidance before you build. It matters most when a tool takes a risky step, such as a deploy or a payment.